A volunteer building a sheet-music catalog for community choirs has a new AWS account and a half-written Terraform file. The file asks for a workspace ID, and she has no workspace yet.

On Claude Platform on AWS, the first workspace is created in the AWS Console. Once it exists, she notes its ID and its AWS region, then fills in the provider block of the Anthropic Terraform provider. Four arguments are required:

```hcl
provider "anthropic" {
  platform       = "aws"
  aws_region     = "us-west-2"
  aws_account_id = "123456789012"
  workspace_id   = "wrkspc_01AbCdEf23GhIj"
}
```

`platform = "aws"` selects Claude Platform on AWS. `workspace_id` is the ID of the workspace she made, and `aws_region` is the region of that same workspace. `aws_account_id` is her AWS account, and the provider stops unless the AWS credentials it signs requests with belong to that account.